A marine biologist who studies a little-known invertebrate wants to bring gene editing to it. He can't tell whether that would open up his field or add one more entry to a long list of similar papers.

The scientific-problem-selection skill in Anthropic's Bio-Research plugin treats this as a trap named "Applying Existing Tool to New System." It says that an idea like "Let's use CRISPR in my organism" can be valuable but risks crowding and incrementalism. The plan works when the scientist is enabling a field that truly needs the capability. It fails when the tool is already widely applied, because the contribution will then be incremental. The self-check asks whether applying the tool will open new biological questions or just extend existing observations, and the skill tells Claude to help the user evaluate this honestly.